The totals don't match at a language-tutoring marketplace. A developer summed the estimated costs from her Claude Code report and got far less than the company spends on Claude, which also powers the product's practice chatbot.

Her report uses the Claude Code Analytics API, which is for understanding and optimizing a team's development workflow. It covers sessions, lines of code, commits, pull requests, tool acceptance, and estimated cost for Claude Code usage on the Claude API. The chatbot's traffic isn't Claude Code usage.

Related APIs answer different questions:

- **Usage and Cost Analytics API:** tracks token usage and cost across the organization, which is what she needs for company-wide spending.
- **Compliance API:** retrieves audit and activity data.
- **Claude Code Analytics API:** remains the right one for daily developer productivity metrics.